**Resumable Messages troubleshooting: scope and precedence**

Resumable Messages troubleshooting is the set of fixes for continuing a turn that has no resumption token and for repairing a resuming request that fails. It applies to any request that enables Resumable Messages, a Claude Platform beta (header `resumption-2026-10-08`). For such a request, these fixes take the place of the steps that another feature gives for the same stop.